**Coverage of the Zoom plugin's Meetings API inventory**

The Zoom Meetings API inventory in the partner-built Zoom plugin (anthropics/knowledge-work-plugins) lists 183 endpoint operations across 128 path templates, grouped under 19 tags. A tag is the heading under which related operations are listed. The six largest tags are:

| Tag | Operations |
|---|---|
| Webinars | 53 |
| Reports | 23 |
| Cloud Recording | 17 |
| Devices | 13 |
| Meetings | 13 |
| Invitation & Registration | 10 |